**So I've got my map of old event IDs after reconnecting to a Claude Managed Agents session in Go. What should the live loop actually do with it?**

Look up each event from `stream.Current()` in the map, `continue` if it's there, and otherwise add its ID before handling it with a type switch on `AsAny()`. Here `stream` comes from `client.Beta.Sessions.Events.StreamEvents` in the Anthropic Go SDK:

```go
tail:
for stream.Next() {
    event := stream.Current()
    if _, seen := seenEventIDs[event.ID]; seen {
        continue
    }
    seenEventIDs[event.ID] = struct{}{}
    switch event := event.AsAny().(type) {
    case anthropic.BetaManagedAgentsAgentMessageEvent:
        for _, block := range event.Content {
            fmt.Print(block.Text)
        }
    case anthropic.BetaManagedAgentsSessionStatusIdleEvent:
        if event.StopReason.Type != "requires_action" {
            break tail
        }
    }
}
if err := stream.Err(); err != nil {
    panic(err)
}
```

Check `stream.Err()` after the loop ends. This loop omits confirmations, and paused `ask` tool calls still have to be answered.